Fork pull requests are the risk to check for when reviewing a Claude API federation rule for GitHub Actions. Under Workload Identity Federation (WIF), the rule decides which workflow runs may trade GitHub's identity token for an Anthropic access token. If the rule covers all of an organization's repositories and places no limit on `ref`, a `pull_request` run from a fork qualifies, and whoever opened that pull request could receive a federated token. The setting that creates this exposure is an organization-wide `subject_prefix` of `repo:your-org/*` with no other constraints beside it.